Browsing the test data of the Anthropic SDK for PHP for the first time, a new contributor sees file names that appear twice with different endings, spread over two folders, and wants to know how they fit together. In anthropics/anthropic-sdk-php, each shared accumulator fixture case is a pair of files sharing a basename: `<case>.txt` and `<case>.json`. The first is the captured streaming response, and the second is the message expected from the accumulator, the code that folds stream events into one message.

The folder identifies the stream. Cases under `ga/` belong to the `/v1/messages` stream, and cases under `beta/` belong to the beta stream. To read one case, she picks the folder for the stream she cares about and opens the two files with the matching basename.